Checking each message before it goes out is the advice given to people who answer TimelinesAI WhatsApp chats from Claude, since the messages are real. The same Claude marketplace listing states that the user's own TimelinesAI permissions govern every action taken. Both statements appear in the listing for Business API Inbox for WhatsApp, the plugin made by IniTech Software (TimelinesAI).